**Why an instruction from chat can disappear in a long session**

An instruction typed only into a Claude Code conversation may be lost as the session grows. Once the conversation nears the auto-compact window, Claude Code summarizes it automatically, a process called compaction. What you wrote in the project-root CLAUDE.md file is retained through that process. So is auto memory, which holds notes Claude writes based on your corrections and preferences.